Someone who runs a backend on Neon and wants to manage it with a Claude plugin can find one in the Claude plugin marketplace. The management happens through a pair of components, one being the Neon agent skills and the other the Neon MCP Server. The plugin that brings them together is listed under the single name Neon.